Claude Science (beta) in Claude keeps the core work of the former standalone Claude Science desktop app. Once a user turns it on, they can analyze data, connect to remote compute, search scientific databases, review the literature, and create reproducible figures. Members of Team and Enterprise organizations may have to wait for an admin, who may need to turn on or allow Claude Science before they can use it.